The row-drop rule removes a Claude model tier's higher-effort cells from an eval-driven cost search as soon as that tier passes the quality floor at some effort level. Each of those cells costs more than the one that passed, so none can displace it as the incumbent, the passing cell to beat, whether it would clear the floor or not. No assumption about quality is involved, and the rule holds even when quality is non-monotonic in effort.